A logistics team building a shipment-tracking chatbot keeps most of its infrastructure in a favorite AWS region and creates its Anthropic storage bucket there out of habit. The check in the Claude Console then fails.

With Enterprise Frontier Safeguards (EFS), a bucket in any region other than the one entered in the Console fails **Test setup**. The CloudFormation template that creates the bucket, key and roles goes out as one stack in `us-east-1`, unless the Console shows a different region, in which case that region goes in the command:

```bash
aws cloudformation deploy --stack-name anthropic-storage-<RoleDigest value> \
  --region us-east-1 --template-file <file> \
  --capabilities CAPABILITY_NAMED_IAM \
  --parameter-overrides OrganizationId=... BucketName=... RoleDigest=...
```

`RoleDigest` is the 20-character value that makes the stack's role names its own. The Console's command has this shape with the team's values filled in, and may add options. After the deploy, the team presses **Test setup** in the Console.